**Q: Is link sharing for Claude artifacts paid-only? I'm on the Free plan.**

No. Sharing an artifact with anyone who has the link is offered on Free, Pro, Max, Ultra, Team and Enterprise. The Free plan adds two conditions: it works only for docs, slides and sheets, and your account must be at least 30 days old. If your account is newer than that, or the artifact is another type, link sharing isn't available to you on Free.

Other sharing options are tied to organization plans. Sharing with everyone in your organization, or with specific people in it, requires Team or Enterprise, and sharing with groups requires Enterprise.